People who want to handle their email, calendars and contacts from inside Claude can find a plugin for that purpose in the Claude marketplace. The plugin relies on an MCP server supplied by the email client it is named after, and that client is Airmail. In the marketplace, the entry appears under the name Airmail, with the summary "Manage emails, calendars, contacts, and more from Claude using Airmail's MCP server."